**How to turn on automatic caching in Python and confirm that it works**

These steps use the Anthropic Python SDK, the Messages API and Claude Opus 5.5. Prompt caching lets Claude skip rereading earlier conversation text from the start, and automatic caching moves the cache marker to the end of each request for you.

**Step 1: Add the top-level field.** Pass `cache_control` next to `model` and `messages`. Here `messages` is the list holding the conversation so far.

```python
import anthropic

client = anthropic.Anthropic()

response = client.messages.create(
    model="claude-opus-5-5",
    max_tokens=4096,
    cache_control={"type": "ephemeral"},  # turns on automatic caching
    system="You are a helpful assistant that remembers our conversation.",
    messages=messages,
)
print(response.usage)
```

**Step 2: Repeat it on every turn.** Settings don't carry over from one request to the next, so each call needs the field.

**Step 3: Read the printed usage.** The `usage` field holds three token counts, and their sum covers all the text your app sent in that request. `cache_read_input_tokens` counts what came from the cache, `cache_creation_input_tokens` counts what was written to it, and `input_tokens` counts what wasn't cached.

**Step 4: Compare several turns.** Any value above 0 in `cache_read_input_tokens` means that the turn read from the cache. In a healthy conversation that number rises turn after turn, while the written count stays small.

**Step 5: Allow for short conversations.** The API doesn't cache short requests. Claude Opus 5.5 needs a request of at least 512 tokens, with the system prompt included in the count. Both cache counts show 0 until the conversation reaches that length, so test with enough text.